The text complexity check is the third step of the English Language Arts sequence in the `k12-lesson-plan-creation` skill, found in Anthropic's k12-teacher-skills repository. It applies only if an anchor text has been identified, whether by the teacher or by the Learning Commons Knowledge Graph. In that case Claude is told to note whether the text's Lexile falls within the correct CCSS (Common Core State Standards) grade-band range and to flag it if it lies outside the band.